**Q: Our company routes Claude Code through a proxy gateway, and requests fail with "Unexpected value(s)" for the `anthropic-beta` header. Sometimes it's "Extra inputs are not permitted". Fix?**

Set the environment variable `CLAUDE_CODE_DISABLE_EXPERIMENTAL_BETAS` to `1`. It is intended for a proxy gateway that rejects requests with either of those errors.

```bash
export CLAUDE_CODE_DISABLE_EXPERIMENTAL_BETAS=1
claude
```

Claude Code then strips three things from its API requests: pre-release `anthropic-beta` request headers, the body fields that pair with those headers, and beta tool-schema fields such as `defer_loading` and `eager_input_streaming`. The trade-off is that you lose pre-release capabilities, and what the variable removes includes MCP tool search.